The rightward cap limits how far the model × effort cost walk raises effort on a Claude model tier that keeps failing the eval's quality floor. It applies once an incumbent exists, that is, once some tier and effort cell has passed and set the cost to beat. From then on the walk moves at most one or two effort notches to the right. The reason is that quality is too weakly monotone in effort for a longer chase to be worthwhile.